Shop Pay is Shopify's wallet. When it is connected to Claude Duet, Claude Duet can use it to pay for purchases that the user has approved. Claude Duet is a research preview offered on Pro and Max plans in the US, and it is the only Claude product where Shop Pay works for now. A typical use is asking Claude Duet to reorder shipping labels, approving the purchase, and letting Claude Duet complete the payment.